Priya, a startup CTO, is sending two developers to a hands-on session. One may use the company's code there; the other, a contractor, has been told by his own firm not to. She asks what each should bring and where each will work.

Anthropic's Claude Code, Level 2 workshop asks every participant to bring one engineering project they would like to hand off to Claude Code. Where the company allows it, they work in their own repo, which suits Priya's first developer. Where it does not, they use Anthropic's practice repo instead, so no company code is needed. The contractor can therefore attend the same 90-minute session and follow the steps without opening his firm's repository.